**Rejecting an unknown environment name in a slash command**

If a Claude Code deploy command should accept only dev, staging or production, it can test its first argument before going further. The allowed names go in a variable, and `grep -w` looks for `$1` among them:

```markdown
valid_envs="dev staging production"
if ! echo "$valid_envs" | grep -w "$1" > /dev/null; then
```

When no match is found, the command states which value was invalid, shows the valid options and exits instead of proceeding. Anthropic's plugin-dev plugin, in the claude-plugins-official repository, presents this check under the name Argument Validation in the advanced-workflows reference of its command-development skill.